**`mcp-publisher init`**

`mcp-publisher init` generates a template `server.json`, the metadata file that describes a Model Context Protocol (MCP) server to the MCP Registry. Run it in the server's project directory:

```bash
mcp-publisher init
```

Some of the information in the template is derived from your project. Open the generated file afterward and edit its contents as necessary before publishing. The MCP Registry is in preview and may undergo breaking changes or data resets before general availability.